Before reading the standard output or exit code of code that Claude ran, a Go program must tell a result from an error, since both share one union field. In the Anthropic Go SDK the test is whether `b.Content.Type` equals `"bash_code_execution_result"`: if so, read `Stdout` and `ReturnCode`, and otherwise read `ErrorCode`. The block being inspected is `BashCodeExecutionToolResultBlock`, returned by `CodeExecutionTool20260521Param`, which needs no beta client and works on `client.Messages.New`.

```go
if b, ok := block.AsAny().(anthropic.BashCodeExecutionToolResultBlock); ok {
    if b.Content.Type != "bash_code_execution_result" {
        fmt.Println(b.Content.ErrorCode)
    } else {
        fmt.Println(b.Content.Stdout, b.Content.ReturnCode)
    }
}
```